SSO (single sign-on) and automatic account creation in a Claude for Teachers organization start with connecting the identity provider. The admin then turns on Require SSO, turns on just-in-time (JIT) or SCIM provisioning, and turns on Restrict organization creation, which stops district emails from creating personal Claude accounts. One consequence to plan for: once automatic account creation is on, email invitations are disabled.